**What the model receives from browser actions**

Page text of any length goes to the model in full, because the Anthropic Python SDK does not trim what a reading member of the browser toolset returns; a driver implementing `get_page_text` must bound it. For actions such as clicks, keep any returned string to a single line. Tab information travels another way: it reaches the model in the `browser_state` block, and whatever `list_tabs`, `new_tab` or `switch_tab` returns stays unseen. To find the type a given member should return, check its signature in the driver's base class.